Halfway through streaming a strict tool call that unlocks a door, a smart-home agent receives an `error` event. Part of the call has already arrived, and the developer wonders whether to run it and carry on.

Do neither. The agent uses message threads (beta header `message-threads-2026-08-12`), where the Claude API keeps the conversation and later requests send only new messages. Rarely, a response fails to match your schema. On models later than Claude 5.5, it can end with the stop reason `schema_enforcement_failed`, or with an `error` event when a stream has already delivered some of a strict tool call.

In either form, skip the response's tool calls and do not continue the thread, even if the API stored that response. Treat a dropped stream the same way when the request uses a strict tool or a JSON output format. Recover by creating a new thread without that response.